The degraded sign-in state is where a Claude Desktop user stays when the app launches and can't reach the bootstrap server, the HTTPS endpoint an organization hosts to deliver each user's configuration. It lasts until the server recovers, unless the device can use an inference connection set in its own configuration. On Claude Desktop 3.6556.1 or later, the tasks, Code sessions, projects, and scheduled tasks already on the device stay listed during that time.